`system`, read from a thread's `agent`, holds the system prompt of a workflow-defined agent in Claude Managed Agents (beta). A dynamic workflow, the plan an agent writes for a workflow run, can define agents itself and write their prompts. For a thread running such an agent, this field shows the prompt the workflow gave it. The reading applies to agents that the workflow defined. No paid turn is involved, even though the full workflow text is returned by no stream or endpoint.